A platform lead already ships Claude Code permission rules to every laptop through MDM. He wants to stop staff from using the experimental scripted tool calls, and creating a one-line server-managed setting looks like the quickest route.

That shortcut would cost him his rules. If `CLAUDE_CODE_EXPERIMENTAL_CODE_MODE` goes into a new higher-ranked source, such as server-managed settings, Claude Code by default ignores the existing policy's permission rules and most of its other settings. To block Code Mode, the feature in which Claude writes JavaScript to make tool calls, he adds the variable to the `env` block of the policy he already deploys through MDM or a managed settings file:

```json
{
  "env": {
    "CLAUDE_CODE_EXPERIMENTAL_CODE_MODE": "0"
  }
}
```

He adds it as well to any server-managed settings that already deliver a policy.